**Decision guide: next steps after a PARTLY PROVEN or NOT PROVEN verdict**

The Code Modernization plugin for Claude Code includes `/code-modernization:modernize-verify`, a command that re-checks whether modernized code behaves like the legacy system and gives each module one verdict: PROVEN, PARTLY PROVEN or NOT PROVEN. For either of the last two, the command instructs Claude to go through the reasons for the verdict in order and turn each into a command the user can act on. Below, `$system` is the name of the system being modernized.

**Was the failure caused by this machine?** Run the test suite somewhere the tool works, meaning a terminal outside the sandbox or CI. Then run `modernize-verify` again.

**Is a P0 business rule untested?** A rule counts as tested only when a test that ran and passed backs it. A rule named only by a skipped, pending or failing test is "named, not run". For a P0 rule in that state, or one that no test names, the test that pins it has to run and pass. Write that test or enable it, keep its result file, and verify again. Adding a rule id such as `RULE-017` to a test, or deleting a skip marker, proves nothing without the passing run.

**Is it some other failing test or difference?** If the cause is not the machine, not an untested P0 rule, and not a difference the notes describe as intended (a person records those), the code goes back to the command that builds it:

```
/code-modernization:modernize-transform $system <module>
```

For a same-stack uplift, which moves code to a newer version of the same technology, the command is:

```
/code-modernization:modernize-uplift $system
```